**Q: `pids.max` in my Claude Code self-hosted runner's cgroup directory says `max`. That means no process limit, yes?**

Only at that level. `pids.max` is the file holding a cgroup's process and thread limit, and `max` says that this particular directory imposes none, but a directory higher up may still set one. To learn the effective limit, read `pids.max` in the runner's cgroup directory and then in every directory above it. Whichever value is lowest is the one in force for the runner and its sessions. You find the starting directory on the host from `/proc/<pid>/cgroup`, using the runner's process ID. Runners are part of self-hosted environments, in public beta on Team and Enterprise plans.